**Q: Claude used to check with me at every step on our internal site during Cowork tasks, and now it just carries on. Is that a bug? Can IT bring the prompts back?**

It was an intended change. Claude Desktop v18.35363.2 (2026-12-04) changed the behavior of the built-in browser, controlled by the managed key `builtinBrowserEnabled`. In a Cowork task that a person attends, Claude no longer asked at each step on a private site that the person had added to Allowed sites. Both conditions matter: someone is attending the task, and that person added the private site to Allowed sites.

An administrator can keep the prompts by setting `mcpPersistentAlwaysAllowEnabled` to `false`. That setting reaches further than the browser, because it also ends saved approvals in Chat and Cowork.